**SessionStart hooks in multi-repository Claude Code cloud sessions**

A SessionStart hook is a command that Claude Code runs after it launches, commonly defined in a repository's `.claude/settings.json`. In an Anthropic-hosted cloud environment, such a hook depends on the session having one repository. When a cloud session has several repositories, hooks from every repository's `.claude/settings.json` are left unloaded, so the hook never fires. Dependencies for those sessions belong in the environment's setup script, which runs before Claude Code launches. Self-hosted environments have their own rules for which repository's settings apply.